The Pedagogy posture part of a guide from `/legal-clinic:build-guide` (legal-clinic plugin, Anthropic's claude-for-legal repository) records how much the skills do and how much the student does. A default is set to `assist`, `guide` or `teach`, and optional overrides cover individual document types:

```
pedagogy_posture_default: [assist | guide | teach]
pedagogy_posture_client_letter: [assist | guide | teach]
pedagogy_posture_memo: [assist | guide | teach]
pedagogy_posture_draft: [assist | guide | teach]
```

The supervisor also supplies a rationale of one or two sentences, so that next semester's supervising attorney can understand why the posture was chosen.